**OAuth authentication for Claude custom connectors**

OAuth authentication is the process you typically go through when adding a custom connector, Claude's link to a remote MCP (Model Context Protocol) server. You securely sign in to the application and grant specific permissions. Claude can then interact with the application on your behalf without ever seeing your actual password. Some connectors use an API key or other fixed credential instead of, or in addition to, OAuth.